`AssumeRole` calls are the events to review when checking who reaches the S3 bucket used for Enterprise Frontier Safeguards (beta) on Claude Platform on AWS. They are calls into the IAM roles that your setup created. Find them in AWS CloudTrail **Event history** in `us-east-2`, even when the bucket is in some other region. Logging object reads, writes and deletes as well is described separately, under "Anthropic's calls in AWS CloudTrail".